The Zoom Daily Usage Report returns a `dates` array in the example response given by the REST API Reports reference of the partner-built Zoom plugin (anthropics/knowledge-work-plugins). Each entry has five fields: `date`, `new_users`, `meetings`, `participants` and `meeting_minutes`. The values below are sample data.

```json
{
  "dates": [
    {
      "date": "2024-01-15",
      "new_users": 5,
      "meetings": 25,
      "participants": 150,
      "meeting_minutes": 3600
    }
  ]
}
```